# Troubleshooting sign-in prompts on a lazy-authentication connector

With lazy authentication, a Claude connector's MCP server allows public tools before sign-in and refuses protected ones until the user authenticates through OAuth. When it works, the refusal makes an inline **Connect** card appear in the conversation, the user signs in through a popup, and Claude retries the identical tool call with the new token, losing no context.

**Symptom: the chat shows "please sign in" text and no Connect card.**
The refusal is probably coming from inside a tool handler. The MCP SDK wraps whatever a running tool returns in an HTTP `200`, and Claude starts sign-in only when the request itself fails with `401 Unauthorized` plus a `WWW-Authenticate` header. Move the check into the HTTP handler, inspect the parsed JSON-RPC body there, and answer before the request reaches the SDK.

**Symptom: the consent prompt asks for more access than the tools need.**
Check whether the `WWW-Authenticate` header includes `scope`. When that optional parameter is absent, Claude requests all scopes advertised under `scopes_supported` in the protected resource metadata, and adds `offline_access` if the authorization server metadata lists it. Naming the minimum scopes, as in `scope="orders:read"`, tells Claude exactly what to request.

**Symptom: a protected call succeeds and the user saw no prompt.**
This can be correct behavior. If the user's organization has Enterprise Managed Auth configured for the connector, the server's refusal triggers a silent token exchange in place of the **Connect** card, and Claude retries the call automatically.

**Symptom: public tools never prompt for sign-in.**
That is by design, since Claude calls public tools with no sign-in prompt.